`sts:GetWebIdentityToken` and `sts:TagGetWebIdentityToken` are two AWS STS actions that an IAM principal must hold to call the API on Claude Platform on AWS. They are required in addition to `aws-external-anthropic:CreateInference`, which is granted on the workspace. When a request fails with a 403 `permission_error` that mentions either STS action, look at the principal named in the error message and grant it both actions, even if only one was mentioned.